Schemas for strict tool use are written in standard JSON Schema format, using keywords such as `type`, `properties`, `enum`, `required` and `additionalProperties`. The format is standard, but coverage is partial: a Claude API tool with `strict: true` supports a subset of JSON Schema, with some limitations. A developer writing the tool's `input_schema`, the property that describes its arguments, should therefore stay within that supported subset and not assume that every JSON Schema feature is available.